**Corrupted JSON-RPC messages in a TypeScript MCP server over STDIO**

When a TypeScript Model Context Protocol (MCP) server uses the STDIO transport, log text sent to stdout damages the JSON-RPC messages, and the server stops working correctly. One call to search the code for is `console.log()`, since standard output is its default destination. A STDIO server should contain no such calls at all. A line like the first one below needs to become the second, which goes to stderr:

```javascript
console.log("Server started");   // breaks a STDIO server
console.error("Server started"); // stderr is safe
```

Servers on HTTP are exempt from this rule.